**Saved notes are exact, but the agent chooses them**

Among the ways to manage an agent's context on the Claude API, one keeps everything it is given intact yet depends on the agent deciding well what to record. If a research agent writes a comparative summary to a file, a future session can read that summary without loss. If it leaves out an important figure, the file cannot supply it. This trade-off belongs to the memory tool, the feature for structured note-taking in persistent storage outside the active context window.